**Q: Max subscriber here. Burned through my Fable weekly limit in Claude Code. Options?**

You can enable usage credits, which let you keep using Claude on the Max plan after reaching any of its three limits: the five-hour session limit, the general weekly limit, or the separate weekly limit for Fable. If you hit limits consistently, consider upgrading to the Ultra plan. For an intensive coding sprint, you can switch to a Claude Console account and purchase API usage credits. Waiting until the usage limits reset is the fourth choice. The monthly API credits included with Max are not an option here, since they can't be used in Claude Code or the Claude apps, including for usage credits.